**"Toward human-on-the-loop: How Mercari is transforming our software development into AI-native"**

"Toward human-on-the-loop: How Mercari is transforming our software development into AI-native" was a session at Code w/ Claude 2026. It featured Yu Nakai, who shared how Mercari built two things: Agent-Spec Driven Development, abbreviated ASDD, and an Agent Harness. Mercari built them in order to shift from Human-in-the-Loop to Human-on-the-Loop, the arrangement named in the session's title.